**The file frame is untrusted input (Inference hooks)**

The file frame is the request that Inference hooks (Claude Enterprise only) sends to an organization's AI security server when a file check covers an upload. File checks are in beta. The server should treat the frame as untrusted. `file_name` is the caller's choice, and Anthropic can also clean or shorten it. The caller can influence `media_type` and `size_bytes`. None of these three fields has to agree with the real file. The bytes in `content.data` arrive as the caller sent them, unchecked, and may be malformed or built to harm a parser.